**Staging passes, production rejects everything**

A veterinary clinic's appointment assistant was migrated from Amazon Bedrock to Claude Platform on AWS. It worked for a week in the staging AWS account. Deployed unchanged to the production account, which had only ever used Bedrock, it failed on every request with a federation error.

The missing piece is an account-level step. Outbound web identity federation must be enabled once for each AWS account that hasn't used Claude Platform on AWS, before the first request. The platform's gateway calls AWS STS to get a JWT (a signed token) that it forwards to Anthropic. Staging had federation enabled; production did not.

Bedrock doesn't require this step, so years of working Bedrock traffic say nothing about it, and it is easy to miss when migrating. The fix is to enable outbound web identity federation in the production account and in each further account before it sends traffic.